**An unfinished move from August 2026**

In August 2026 a user began transferring personal account data into some organization, with no domain claim prompting it, and the transfer never finished. That user's claude.ai and Cowork instructions are both withheld today, even if the destination had no link to your parent organization. Beginning the move before September 1, 2026 (UTC) is sufficient. This is one of the withholding conditions of `GET /v1/compliance/organizations/{org_uuid}/user_preferences`, a beta Claude Compliance API endpoint for Claude Enterprise organizations.